**When a workflow breaks a rule after its run has begun**

A Claude Managed Agents workflow run (beta) can start successfully and still turn out to be invalid. The server may discover only later that the workflow, the agent-written program being executed, violates one of its rules for workflows. This case is distinct from going over a limit. The client is told through a `workflow_run.error` event, and the error that can then end the run is `program_error`.